Getting hold of a presentation that Claude built with a skill follows the route of any code execution file in the Anthropic Go SDK. The result blocks list generated files by `FileID`, and `client.Files.Download` retrieves them. A code execution tool must also be declared in the request's `Tools`, for example `CodeExecutionTool20260521Param`, since that is a requirement of Agent Skills on the Messages API.

```go
// In the request
Tools: []anthropic.ToolUnionParam{
    {OfCodeExecutionTool20260521: &anthropic.CodeExecutionTool20260521Param{}},
},
```

```go
// For each FileID found in the result blocks
file, err := client.Files.Download(ctx, id, anthropic.FileDownloadParams{})
```